You have ruled out every named cause: the claude.ai project is not deleted, it belongs to your organization, it has no trusted-device protection, and claude.ai didn't create it for one of its features. A request to read or set its cost labels may still answer `404`, because those four cases are only some of the projects that produce the error. Error handling for the Admin API project tag endpoints (beta, eligible Claude Enterprise organizations) should therefore allow for a `404` that matches none of them.